**Adding or dropping an MCP server means editing two arrays**

A developer who removes a Model Context Protocol (MCP) server from an agent definition, but leaves its toolset behind, ends up with a definition that the API rejects. Declaring a new server without giving it a toolset is rejected too. Claude Managed Agents (beta) checks the link in both directions: every entry of `mcp_servers` needs an `mcp_toolset` in the `tools` array that references it, and every `mcp_toolset` needs a declared server to reference.